**Reply to a colleague: adding an MCP server halfway through a Claude Managed Agents session**

Dana,

You asked whether your triage session can pick up the Linear MCP (Model Context Protocol) server now, without starting over. Partly, and the limit is credentials.

The tool side can change. While the session is `idle`, `sessions.update()` can replace `agent.tools` and `agent.mcp_servers`. That override is local to the session, so the agent object stays as it is and your other sessions won't notice. It replaces rather than appends, so include the entries you want to keep.

If you want the agent to see only part of Linear, disable the server's tools by default and switch on the ones you trust, using each tool's bare name as Linear's server reports it (`tool_you_want` is a placeholder):

```json
{
  "mcp_servers": [
    { "type": "url", "name": "linear", "url": "https://mcp.linear.app/mcp" }
  ],
  "tools": [
    {
      "type": "mcp_toolset",
      "mcp_server_name": "linear",
      "default_config": { "enabled": false },
      "configs": [{ "name": "tool_you_want", "enabled": true }]
    }
  ]
}
```

Now the catch. A server declaration carries `type`, `name` and `url` and has no auth field, which is what keeps secrets out of agent definitions that get reused. The OAuth credentials live in a vault, and a session receives its vaults through `vault_ids` at creation only. No update can change that list.

So check what you passed when you created the session. If one of those vaults has a credential for Linear's URL, the update is enough. If the credential sits in a vault you didn't attach, create a new session that names it:

```json
{
  "agent": "agent_abc123",
  "environment_id": "env_abc123",
  "vault_ids": ["vlt_abc123"]
}
```

Priya